Developers who already use the AWS CLI can reach Claude Platform on AWS, the Anthropic-operated Claude API billed through AWS, from Claude Desktop on 3P 19.9903.0 or later by using a named profile on every device. Its role gets the same IAM permissions as AWS sign-in: `aws-external-anthropic:CreateInference` and `aws-external-anthropic:CountTokens` on the workspace ARN, `sts:TagGetWebIdentityToken`, and `sts:GetWebIdentityToken` limited to the audiences `https://api.anthropic.com` and `https://platform.claude.com` when `aws:CalledViaLast` is `aws-external-anthropic.amazonaws.com`. In the app, **Developer > Configure Third-Party Inference…** has a **Connection** section where **Inference provider** becomes **Claude Platform on AWS**. The **Credential kind** for this method is **Cloud vendor profile**.